**Should I move my request edits into the new HTTP client?**

*PHP app. A middleware replaces each outgoing request with an annotated one. Now I'm passing `requestOptions: ['transporter' => $httpClient]` to the Anthropic SDK. Do I need to redo the annotation inside that client?*

No, leave it in the middleware. A custom HTTP client doesn't bypass Anthropic SDK middleware. Every registered middleware runs its "before" code first, which in PHP is the code ahead of the `$next($request)` call. Only after that does the request reach the HTTP client, so your transporter receives the request that the middleware forwarded.

The response returns along the same path, from the HTTP client back through each middleware's "after" code. The other SDKs that accept a replacement HTTP client, such as Python with `http_client`, behave the same way.